Marcus drafted a proposal to let Model Context Protocol tools declare which kind of model suits them best. Before pushing it further, he wants informed reviewers who know the neighbouring proposals, and so far only two coworkers have read it.

The MCP Tool Annotations Interest Group is the right audience. Reviewing SEPs (proposals to change the MCP specification) that add new tool annotations or modify existing ones is in its scope, and it provides feedback on them. The examples its charter names are trust/sensitivity, agency and model preferences, and the list is open to other kinds as well. Marcus's idea falls under model preferences, a theme already on the group's initial agenda through SEP-2417, "Model Preferences for Tools". He should expect feedback and recommendations, since the group's views are not binding and adoption is decided through the SEP process.